When a team needs to replace its current identity provider with another one, the Claude Help Center treats the change as a topic of its own, distinct from the article on setting up single sign-on (SSO). The guidance is part of the identity management collection. Its title, which uses IdP as the short form of Identity Provider, is "Switch to a different Identity Provider (IdP)".